**Q: My MCP server takes a static API key. The console rejected my `X-API-Key` header and suggested a headers helper script. Will that work for the Office add-in?**

It won't. A headers helper script removes the server from the Claude for Microsoft 365 add-in, which needs "Headers helper script" to be empty. The header route is closed too, since the Enterprise Admin Console refuses any header that looks like a credential, such as `Authorization` or `X-API-Key`. When members sign in through the console, the add-in has no supported way to send a fixed key or token. Use OAuth sign-in for a server that needs a credential. Each member then selects "Connect" in the "Connectors" menu, and the authorization server must support dynamic client registration.